A person blocked from using a personal account in Claude Desktop may still be able to use it at claude.ai in a browser or in the mobile apps, because those sign-ins are outside the desktop app. A different computer login on the very same device is likewise uncovered. These gaps are part of how the Enterprise Admin Console's **Block other accounts after a member signs in** switch works.